**One managed policy plus one policy of your own: preparing a worker's IAM principal**

On Claude Platform on AWS, the principal behind a self-hosted worker for Claude Managed Agents (beta) gets its access from two places. Attaching a managed policy is only part of the setup, because two AWS Security Token Service actions must also be granted through your own policy. The managed policy is `AnthropicSelfHostedEnvironmentAccess`, and the actions are `sts:GetWebIdentityToken` and `sts:TagGetWebIdentityToken`.